Handlers written for `event_start` and `event_delta` will sit unused unless the client asks for those events when it opens a Claude Managed Agents (beta) session stream. They are live-preview events on the SSE (server-sent events) connection, and they are off until requested. A client chooses what to preview, the agent's messages (`agent.message`) or its thinking (`agent.thinking`), and passes that value in the optional `event_deltas[]` parameter of StreamEvents. For thinking previews the request is `GET /v1/sessions/{session_id}/events/stream?event_deltas[]=agent.thinking`.